# An onboarding conversation about tool search, toolsets and strict mode

Priya had just joined a team whose agent runs on `claude-sonnet-5-5` with the Claude API's tool search tool, which lets Claude discover deferred tools (those set to `defer_loading: true`) when it needs them. Marek walked her through the configuration.

**Priya:** We use the BM25 variant. Would the regex variant look at different parts of our tools?

**Marek:** No. One takes a Python regex and the other takes natural language, but both scan the same four things: the tool's name, its description, its argument names and its argument descriptions. Both are available on Claude 4.5 and later models.

**Priya:** Our custom tools have `defer_loading` on the definition. The `computer_toolset_20260801` entry doesn't. Is that an oversight?

**Marek:** It's required. The API rejects a request that sets the flag at the entry level of the computer use toolset. The flag is set for each member tool in the entry's `configs` object. The browser use toolset, `browser_toolset_20260801`, follows the same rule.

**Priya:** If it's per member, can I keep one loaded and defer the rest?

**Marek:** All enabled members have to resolve to the same value. The toolset is deferred as one piece and expanded as one piece. Once a search turns it up, every enabled member loads together.

**Priya:** Some of our custom tools use strict mode. Does the API recompile the grammar because they're deferred?

**Marek:** Not on our model. For Claude 5.5 and earlier models, the strict mode grammar is built from the full list of tools, so using `defer_loading` alongside it doesn't force a recompile. That statement covers Claude 5.5 and earlier, which includes `claude-sonnet-5-5`.